`output_config.format`, the Claude API field for JSON outputs, has a limited reach: the schema placed there applies to Claude's direct output and nothing else. Tool calls fall outside it, and so do tool results and thinking. A supported model such as `claude-opus-5-6` can therefore think freely and still deliver structured output in its final response.